**Worked example: retiring a beta MCP tunnel on a Docker Compose host**

A Claude Enterprise administrator runs a tunnel from the research preview's Docker Compose file, and its page carries the banner "This is a beta tunnel". The replacement, `mcp-tunnel-3`, already runs from its own directory and has passed the test tool call.

While members move over, the administrator checks that the old install's renewal job still runs on the host's schedule. The old server certificate lasts 90 days, and the tunnel must keep working until it has been replaced.

Members reconnect, and an Owner removes the old connectors. Now the administrator changes to the old install's directory, confirms that it isn't the `mcp-tunnel-3` directory, and stops the stack:

```bash
docker compose down
```

Next, the administrator takes the old install's renewal job off the host's schedule.

Archiving follows. The Owner opens the tunnel that has the old domain, opens its three-dot menu, and selects **Archive**. This action is permanent, so the Owner reads the domain before confirming the choice. No revocation precedes it, because this kind of tunnel has neither connect tokens nor setup tokens.

Last, the administrator deletes the old install's `data/` directory, which holds its credentials, and refers to it by full path in a command that doesn't name `mcp-tunnel-3`. Had the old tunnel run on several hosts, the stop and the credential deletion would be repeated for every install.